**Q: I'm writing my first custom adapter for the hillclimb eval report. Which pieces of data do I absolutely have to put in the state file?**

Three top-level fields in the hillclimb v2 `state.json` are marked required:

```ts
metrics: Metric[],    // what each example is graded on
variants: Variant[],  // baseline first
examples: Example[],  // every row in the eval set
```

`metrics` lists the things each example is graded on. `variants` lists the versions being compared, and the baseline goes at the front of the array. `examples` holds every row in the eval set. Other fields, such as `source`, `perf_fields`, `metrics_md` and `summary`, are optional, and the renderer that builds `report.html` hides whatever you leave out.